**Q: My messages are byte-for-byte the same between calls. How could a different effort level touch the prompt cache?**

In the Claude Messages API, the top-level `output_config.effort` shapes the rendered prompt. Changing that value between requests can therefore invalidate cached prefixes from earlier turns, even when the contents of `messages` haven't moved.

What to do depends on the model. If it supports per-message effort, which sets a new level through a `system` message in `messages`, use that to vary the level and keep the cache. If it doesn't, and you rely on prompt caching across a long session, decide on one effort level when the session begins and send that same top-level value on every request.